# Design note: Defense Access across three environments

**Context.** Our security operations team holds Defense Access, one of three tiers in Anthropic's Cyber Verification Program (CVP). We considered using it in Claude Console, Amazon Bedrock, and Google Cloud Agent Platform. Each environment has a different condition.

**Claude Console.** Our scripts authenticate with API keys, and that has a time limit. Until February 28, 2027, a Defense Access workspace allows only API keys that expire within seven days, so we have to reissue keys at least that often. After that date Defense Access doesn't allow API keys. A move to a higher tier wouldn't help, since Red Team Access and Specialized Access need API keys turned off.

The same date is the deadline for the updated Defense Access security requirements. If we haven't met them by February 28, 2027, our CVP access turns off and stays off until we do. We will build nothing new that depends on keys in this workspace.

**Amazon Bedrock.** CVP on Bedrock depends on holding a data retention exemption that covers CVP. We don't have one, so Bedrock is out of scope. An organization that has the exemption links its account, opens the Cyber Verification Program page in the Verification Portal, and turns on its tier under "Access on linked accounts."

**Google Cloud Agent Platform.** Activation here has three parts: linking the project, turning on the tier, and setting up data sharing. The steps are repeated for each project, and data sharing is turned on for each model and location in use.

**Decision.** We will run Defense Access in a Console workspace and in one Google Cloud Agent Platform project, and finish the Console security work before the February 2027 deadline.